**Designing a config table for Claude Managed Agents. One column for the agent ID is enough, yes?**

Add a second column for the version. After `POST /v1/agents` returns, store both `agent.id` and `agent.version`. The ID is what every later session reuses. The ID and version together make up the reference that pins a session to one exact version of the agent. In Python, that value for the session's `agent` field looks like this:

```python
agent_ref = {"type": "agent", "id": agent.id, "version": agent.version}
```

With only the ID saved, you can pass it as a plain string, but that shorthand resolves to the latest version. Managed Agents is in beta, and each update that changes an agent creates a new version, so "latest" can differ from the config you originally created.